**Requiring approval on every call to a managed MCP tool**

Sometimes an organization wants each of Claude's calls to a tool approved individually, with no option to approve it for a whole session or permanently. In Claude Desktop on a third-party (3P) deployment, that state is `"ask"`, set in the `toolPolicy` of the server's `managedMcpServers` entry. The person is not always the one who responds, since a hook from a plugin can reply to the prompt for them. To run only hooks supplied by Claude Code managed settings, turn off user hooks.

```json
"toolPolicy": { "placeholder_tool_name": "ask" }
```